Preserved thinking determines when a running conversation from an older model becomes vulnerable to the Claude Opus 5.6 prefix check, the test for edits ahead of returned thinking blocks. For conversations begun on Claude Opus 5, 4.8, 4.7, 4.6, 4.5, 4.1, or Claude Sonnet 5, an edit can fail only if blocks from a model with preserved thinking, such as Claude Opus 5.6, are already present. Coming from Claude Opus 5.5, Claude Sonnet 5.5, or Claude Sonnet 5.6, the check also covers blocks produced before the switch.